**Q: I'm new to sales enablement. What was wrong with how reps trained before tools like Yoodli came along?**

Anthropic's case study on Yoodli, an AI roleplay platform built on Claude, says enterprise teams relied on classroom sessions, recorded examples and occasional manager-led practice. Roleplays took significant manager time, and feedback quality varied with the coach. Call analytics let teams review a conversation afterward but offered no scalable way to practice beforehand. Enablement leaders also had little visibility into who had practiced, how well they performed, or whether new messaging was being adopted. Yoodli CTO Derek Sessions put it this way: "Too often, reps learned how to handle critical conversations through real experience on live customer calls rather than structured, repeatable practice."